Grace is adding login protection to a file-browsing MCP server that runs over HTTP. Her first version returns a bare rejection to requests with no token, which leaves client apps with no idea where to look next or what to ask for.

MCP authorization (specification version 2026-07-28) shows what a 401 response with scope guidance looks like:

```http
HTTP/1.1 401 Unauthorized
WWW-Authenticate: Bearer resource_metadata="https://mcp.example.com/.well-known/oauth-protected-resource",
                         scope="files:read"
```

The `WWW-Authenticate` header carries two pieces of information. `resource_metadata` is the URL of the Protected Resource Metadata document, which the client requests in order to find the authorization server. `scope` names the permission needed for the resource, here `files:read`; MCP servers SHOULD include it. Grace replaces the example host and scope with her server's own values.